**Q: I see `content_redaction_enabled` is true. So Claude scrubs sensitive data out of our chats now? Where's the toggle?**

The name suggests that, but it isn't what the value means. `content_redaction_enabled`, returned by the Compliance API endpoint `GET /v1/compliance/organizations/{organization_id}/settings`, reports whether content redaction applies to the organization. A true value does not mean that Claude removes sensitive data from conversations, so don't rely on it for that.

You won't find a direct toggle either. Admins cannot change this setting directly, because it depends on arrangements with Anthropic, such as the HIPAA configuration or organization-wide zero data retention.